**I opened /diff in Claude Code and my test files aren't in the list, even though I'm sure Claude touched them. A colleague also says he moves around with the arrow keys, while I've been clicking. Are we using the same thing?**

You are both using the `/diff` viewer, which shows your uncommitted changes, but it can open in two layouts.

When it opens above the prompt, the up and down arrows move between files and Enter opens the selected one. That is your colleague's view.

When it opens as a panel beside the conversation, you click a file to jump to it. The panel hides test files and generated files until you click their count line, so click that line to bring your tests into view.